Official SDKs for the Model Context Protocol (MCP) exist in ten programming languages, as listed in the 2026-07-28 MCP documentation: TypeScript, Python, C#, Go, Rust, Ruby, Swift, Java, PHP and Kotlin. An SDK here is a library for building MCP servers and MCP clients. The ten are not all ranked alike, because each one is assigned a tier that reflects feature completeness, protocol support and maintenance commitment.